**The DevExpress Blazor Components listing shows "Verified" as its developer tier. I take that to mean Anthropic checked who the developer is. Correct?**

That reading is correct. In the Claude marketplace, Verified plugins come from developers whose identity Anthropic has verified, and DevExpress Blazor Components carries the Verified developer tier. The definition concerns the identity of the developer behind the plugin. The plugin in question is the bundle of DevExpress Blazor skills for components such as Grid, charts, Pivot Table and Scheduler.